The agent's shell in the Sentry autofix quickstart (anthropics/claude-quickstarts) has the permission policy `always_allow`, and it reads text that attackers can write. The design rules in the quickstart's CLAUDE.md therefore say that anything that could widen what it reaches "needs the same scrutiny as handing a stranger that capability." Four examples are named: a new `allowed_hosts` entry, an enabled web tool, `update_issue`, and `execute_sentry_tool`. The rule applies to anyone editing this Managed Agents project.